Dana's support console, written in Java, pulls the list of user profiles and sorts it alphabetically in memory before showing it to staff. She would like the list to arrive already in name order.

The Anthropic Java SDK added that in version 2.60.0 (2026-09-01), which introduced sorting of the user profile list by name with `order_by=name`. With 2.60.0 or later she sets `order_by=name` on the list request in place of her own sort. The same release added the `external_user_onboarded_at` field to user profiles.

A further addition followed in version 2.62.0 (2026-09-10): user profiles gained `external_user_details`, and the SDK added the beta value `user-profiles-2026-09-04`. If her console needs `external_user_details` as well as name sorting, 2.62.0 is her minimum version.